**Q: Is it safe to migrate the whole company to custom roles in Claude Enterprise in one go? And if it breaks, what's the way back?**

Anthropic recommends migrating in stages, whether you use group mappings or the bulk assignment tool. Begin with a pilot group of one team or department. After moving them to the "Custom" role, verify that they have the correct feature access given their group and role assignments. Expand to more members once you've confirmed the setup works.

If something isn't right, switch the affected members back to their previous role while you adjust. Exporting a CSV from Organization settings > Members before making changes gives you a reference for restoring access.